**A cheaper model takes the easy turn and misses the reasoning**

Your router sends a simple follow-up from a Claude Opus 5.5 conversation to Claude Sonnet 5.5. The Claude API returns 200, yet the earlier `thinking` blocks never reach the model; they are dropped as `model_binding_mismatch`. Neither `"error"` nor `"drop_block"` mode of `prefix_mismatch_behavior` alters that status. The same happens going from Claude Fable 5.1 to Claude Opus 5.5, Claude Opus 5 or Claude Fable 5. Every switch of this kind, where the new model cannot read the old blocks, is called a downgrade.